**`The home directory is trusted one session at a time` in Claude Code**

This variant of the `Workspace not trusted` error appears when a background session's directory is your home directory. Claude Code never saves workspace trust for the home directory, so having accepted the trust dialog there in an earlier session doesn't count. Either run the command from a terminal in your home directory, where the dialog can appear, or start the background session from a project directory instead.